**OpenShell RFC 0002, "Agent-Driven Policy Management"**

RFC 0002 of NVIDIA OpenShell plans pieces that the openshell-policy reference in anthropics/claude-quickstarts builds for itself today. The reference's architecture document says to prefer the upstream version as each ships. The organization ceiling and the `trusted_agent_within_ceiling` approval mode would replace the ceiling proof in `grow`, which decides agents' proposals, and approving through the gateway API. `ephemeral_lease` durability would replace part of `shrink`, namely automatic expiry of session grants. `promoted_policy_artifact` would replace the write path of `promote`.